**Q: The law-student plugin's exam forecast gets saved to a dated file per class, correct?**

Correct. The exam-forecast skill in the claude-for-legal law-student plugin writes its result to this path:

```
~/.claude/plugins/config/claude-for-legal/law-student/exam-forecasts/[class]/forecast-[YYYY-MM-DD].md
```

The `[class]` placeholder stands for the class being forecast, and `[YYYY-MM-DD]` puts a date in the name of the Markdown file. The skill's instructions also fix how the saved document is presented: "Framed as weighting heuristic, not prediction." In other words, the file is a guide for dividing review time among topics, based on what the professor's past exams tested. It does not claim to state the contents of the upcoming exam.